**If I override tools on today's session, will tomorrow's sessions from the same agent ID pick that up as the new "latest"?**

They won't. In Claude Managed Agents (beta), creating a session with an `agent_with_overrides` object affects only the session that the request creates. The agent resource isn't modified and no new agent version is produced, so the latest version stays what it was. A session started tomorrow with the plain agent ID string gets the agent's own tools, and other sessions already referencing that agent carry on unaffected.

This also means overrides aren't a way to roll out a lasting change. Each new session that needs the altered `tools`, `model`, `system`, `mcp_servers` or `skills` must include the override in its own create request.